**How to run a contact action and report on it with the Common Room plugin**

These steps follow the contact-actions skill in the Common Room plugin, which directs Claude in enrolling contacts, adding them to a call list or exporting them to a CRM.

1. **Get approval.** Nothing runs until the seller agrees. Claude asks once, covering the audience (or its count and filter), action, destination, sender and any edited messages, and stating what can't be undone for that destination.
2. **Start the run.** Claude calls commonroom_enroll_in_sequence or commonroom_push_contacts, then reports the runId, which identifies the run, along with any contacts rejected up front. A second run is never chained on without asking.
3. **Read the whole log.** Claude calls commonroom_list_action_logs with the runId and follows `nextCursor` until `hasMore` is false. Paging to the end is needed because a run can hold up to 1,000 contacts.
4. **Check for pending outcomes.** Results arrive after the run starts. If most contacts are still pending, Claude says so and offers to check again.
5. **Summarize.** The skill supplies this template:

```
## [Action] — Results
**Run:** [runId] · [destination] · [N] contacts
- Succeeded: [N]
- Failed: [N]
- Pending: [N]

| Failure reason | Contacts | Fix |
|---|---|---|
```

The header line carries the runId, destination and contact count, the list gives the three outcome totals, and the table pairs each failure reason with the contacts it affected and its fix. Only reasons that appear in the action log go into that table.